Assessing an AI vendor's security posture beyond the agreement's text is left to a security team. DPA provisions, which deal with data protection, go to another command, provided its plugin is installed:

```
/privacy-legal:dpa-review
```

Terms that fall outside the configured fallbacks are not accepted or rejected automatically but are routed according to the escalation table in `~/.claude/plugins/config/claude-for-legal/ai-governance-legal/CLAUDE.md`. These three limits mark the stated scope of `vendor-ai-review`, a skill in the `ai-governance-legal` plugin of Anthropic's claude-for-legal repository.